How long the talk runs, who is listening and how many speakers share the time are the details to state first when asking for help with a research presentation. A group might explain that four people will split 12 minutes in front of professors and students. After that context comes the actual request: pull the key findings out of the paper and its data, and organize them into structured materials for presenting. Claude Academy's "Turn research into presentations" use case for Claude.ai opens its workflow with this step.